**Grouping by project alone**

`claude_project_id` on its own in `group_by` yields one total per claude.ai project from the Usage and Cost Analytics API. The Python SDK call for November 2026:

```python
import anthropic

client = anthropic.Anthropic()

rows = client.beta.organization.analytics.cost.list(
    starting_at="2026-11-01T00:00:00Z",
    ending_at="2026-12-01T00:00:00Z",
    group_by=["claude_project_id"],
    limit=1000,
)
```

Swap in `tags.claude_project[cost_code]` as the only value, with your own tag key in place of `cost_code`, to get one total for each value of that project tag. Both groupings are in beta for Claude Enterprise organizations with access to project tags.